**Q: Simplest thing would be adding `-e ANTHROPIC_ENVIRONMENT_KEY` to my `docker run` so each session's container can authenticate. Any reason not to?**

Yes, leave it out. In Claude Managed Agents (beta), the environment key grants access to every session in the self-hosted environment, and the agent's commands are able to read the worker's environment variables. Putting the key in one session's sandbox would therefore expose a credential covering all the other sessions. The key belongs on the host, with the poller that claims work. What goes into the container is the work item's secret, which Anthropic issues for that one session, set as `ANTHROPIC_WORK_SECRET`. The worker authenticates with it. Your API key stays out of the sandbox as well.